An interior design studio's agent saves client style preferences between sessions, and the studio wants a "recently learned" feed that updates whenever a preference changes. Scanning the Console's subscription options, the developer finds creation, archival and deletion of the store, and nothing for edits.

The gap is deliberate. Claude Managed Agents has no `memory_store.updated` webhook. A memory store, the container holding an agent's memories, emits `memory_store.created`, `memory_store.archived` and `memory_store.deleted`. Individual memories and memory versions emit no webhook events at all. An environment's self-hosted work items are equally silent.

Per-memory change tracking is done by polling the memory-versions endpoints. The studio can run a scheduled job that reads the versions and adds new ones to the feed. Deleting a store cascades to its memories and versions without per-memory events, so the single `memory_store.deleted` event is the final signal to clear that store's entries.